**The `external_key_validation` result**

`external_key_validation` is the `type` of the response returned when the Claude Platform Admin API validates an external key for a customer-managed encryption key (CMEK). In the Python SDK, the request is `client.organization.external_keys.validate("ekey_<id>")`, where the argument is the external key ID. When `status` is `failure`, `error` gives the reason. A successful validation has `status` set to `success` and a null `error`:

```json
{ "type": "external_key_validation", "status": "success", "error": null }
```